The fine-tuning API for Claude 3 Haiku in Amazon Bedrock, which creates a custom version of the model from a customer's data, is easy to use, according to Anthropic. In its July 10, 2024 announcement, Anthropic said that companies of all sizes can use it without extensive in-house AI expertise or resources, and that no deep technical expertise is required.